**An attestation can end while you wait for an answer**

Time keeps running on an attestation while its organization waits to hear back about a comment-related refusal on the claude.ai Security posture page. When the original end date comes, the attestation ends, although it and its comment remain stored by Anthropic. Waiting for that date is no way out, because the refusal outlasts it. All of this follows from a refused renewal, which leaves any end date exactly where it was.